**`--tags` replaces, it doesn't append**

The `--tags` option of `az keyvault key set-attributes` replaces the tags on the current version of an Azure Key Vault key. This matters when you add Anthropic's organization tag so that an existing key can act as a customer-managed encryption key (CMEK) for Claude. List every tag that should remain as `name=value` next to the new one. Here an example tag, `team=platform`, is retained:

```bash
az keyvault key set-attributes \
  --vault-name <your-vault-name> \
  --name <your-key-name> \
  --ops wrapKey unwrapKey \
  --tags anthropic-org-<ORGANIZATION_UUID>=true team=platform
```